# Annotated commit history: a Java Foundry client upgraded from SDK v2

This branch moves an application from v2 of the Claude API Java SDK to the release for API version `2026-10-21`. Each commit message records why the edit was needed.

**Commit 1: Log the Foundry URL through `baseUrl()`**

`FoundryBackend.getBaseUrl()` no longer exists. `baseUrl()` returns the address that requests go to, which is the base URL we set or, failing that, the one built from the resource. It ends in `/anthropic`.

**Commit 2: Pass a plain string to the request builder**

A test helper called `baseUrl(Optional<String>)` on the `HttpRequest` builder, and that overload is removed. The remaining `baseUrl(String)` does not accept `null`, so the helper now passes `"https://api.anthropic.com"`.

**Commit 3: Expect `anthropic-version` inside interceptors**

One test asserted that the header was missing when our interceptor, a hook on outgoing requests, ran. That held in v2, where the backend added the default header afterward. The client now adds it before interceptors run, so the assertion is reversed.

**Commit 4: Replace the version header instead of adding to it**

```java
// Removed: now leaves a second value on the request
request.toBuilder()
    .putHeader("anthropic-version", version)
    .build();

// Added
request.toBuilder()
    .replaceHeaders("anthropic-version", version)
    .build();
```

**Commit 5: Update the license list**

The SDK moves from MIT to Apache 2.0 with this release, and in Java that covers every `com.anthropic` artifact. The list is shared with a TypeScript app, so a note was added there: `@anthropic-ai/foundry-sdk`, `@anthropic-ai/bedrock-sdk`, `@anthropic-ai/vertex-sdk`, `@anthropic-ai/aws-sdk`, and `@anthropic-ai/google-cloud-sdk` change license in their own 1.0.0 releases.